Case sensitivity for project tags in a Usage and Cost Analytics API report request is split: values are case-sensitive and keys aren't. Rows in the response show each key as it's stored, and that spelling can differ from what the request sent. Code that pulls a tag value out of a row has to use the stored key. An Enterprise Admin API key that holds the `read:project_tags` scope can list the keys as stored. Reports by project tag are in beta under `analytics-usage-cost-2026-08-24`.